**As an admin, if I cap Claude Code's effort at medium, can a developer raise it by writing a higher cap in their own settings?**

No. `maxEffortLevel` (Claude Code v2.1.267 or later), which caps how much reasoning effort a session can use, is valid in user, project, local and managed settings, and when more than one scope defines a cap, the lowest one applies. A developer's `"xhigh"` loses to your `"medium"`, though they can set something stricter. Put the key in managed settings to enforce it across the organization. If your organization has also set an effort limit for a particular model, Claude Code uses whichever of the two caps is lower. The cap is applied on the client, so some requests can exceed it.